# How to ask for approval before running a custom tool (Claude Managed Agents, TypeScript)

Claude Managed Agents reports a call to a custom tool, a tool that your client code runs, as an `agent.custom_tool_use` event. When its `evaluated_permission` is `"ask"`, the call needs a decision before anything executes. These steps use the TypeScript SDK's `client.beta.sessions.events` methods; permission policies on custom tools first appeared in `@anthropic-ai/sdk` 1.19.0.

1. Get the decision, for example from a function you write, `approvedByUser(name, input)`.
2. Send a `user.tool_confirmation` event with `result` set to `"allow"` or `"deny"`.
3. If approved, run the tool and send its output in a separate `user.custom_tool_result` event. If refused, stop after step 2.

```typescript
const approved = await approvedByUser(event.name, event.input);
await client.beta.sessions.events.send(session.id, {
  events: [{
    type: "user.tool_confirmation",
    tool_use_id: event.id,
    result: approved ? "allow" : "deny"
  }]
});
if (approved) {
  await client.beta.sessions.events.send(session.id, {
    events: [{
      type: "user.custom_tool_result",
      custom_tool_use_id: event.id,
      content: [{ type: "text", text: await callTool(event.name, event.input) }]
    }]
  });
}
```

`callTool(name, input)` is also your own function. Both replies point at the same `event.id`, under different names: the confirmation uses `tool_use_id` and the result uses `custom_tool_use_id`.

These steps don't apply when `evaluated_permission` arrives as `"deny"`. The server answers such a call itself, so you neither run the tool nor send a result.

This inline version has a known gap. Should an interrupt close the call before the tool starts, such as while a person is still deciding, the code above runs the tool anyway. Anthropic's reference custom tool loop, which keeps each call's state from the session's own events, handles that case.